A lab manager at a university has pointed Claude Desktop on 3P at the Claude API by setting `inferenceProvider` to `anthropic`. Now he has to decide how forty researchers will authenticate.

Three credentials work with this provider. He can put a static API key in `inferenceAnthropicApiKey` in the managed configuration. He can set `inferenceCredentialHelper` to an executable that fetches a short-lived credential at runtime. Or he can rely on Claude Console sign-in.

The third option needs no key from him. When the configuration has neither a static key nor a credential helper, every researcher is shown **Sign in with Claude Console** the first time the app launches. If he picks the static key, he should create it in a Console workspace used for nothing else, because the key lands on every device and can access that workspace's uploaded files.